A technical writer keeps a second terminal open next to Claude Code and commits finished chapters there by hand. He worries that the view of changes beside his transcript will go stale after those commits, or after he checks out another branch.

The `/diff` pane, provided by Claude Code's built-in `diff` mod, handles both kinds of change. It refreshes as Claude edits files and runs shell commands, so work done inside the session appears on its own. While the pane is open, it also polls the repository's HEAD, the commit currently checked out. A commit or checkout made elsewhere moves HEAD, so it shows in the pane too. That polling happens while the pane is open.